**Token accounting for progress updates**

Progress updates are notes that supported Claude models, such as `claude-opus-5-5`, write before tool calls and deliver as `thinking` blocks in a beta feature of the Claude API. The returned text is a summary, but the note counts toward `usage.output_tokens` at its full length. Although the update travels in a `thinking` block, its tokens aren't part of `thinking_tokens`.